**Q: Can per-user config for the Claude Office add-in be written through Microsoft Graph?**

Yes. The claude-for-msft-365-install plugin, in Anthropic's anthropics/financial-services repository, has a command for it: `/claude-for-msft-365-install:update-user-attrs`. It writes per-user config for the Claude Office add-in via Microsoft Graph extension attributes. It is a different command from `/claude-for-msft-365-install:bootstrap`, which also deals with per-user needs but does so by building a bootstrap endpoint that the admin hosts for per-user MCP servers, skills and dynamic config. If Microsoft Graph extension attributes are where you want the per-user config written, `update-user-attrs` is the command to run.